**`Tunnel not found` and `Each tunnel has its own domain`, side by side**

These two MCP tunnel setup errors in Claude Enterprise start with a comparison against the tunnel's page in claude.ai.

| Error | Compare | If everything matches |
| --- | --- | --- |
| 404 `Tunnel not found` | Tunnel ID | Run setup with a new token |
| `Each tunnel has its own domain` | Tunnel ID and domain | Correct the wrong tunnel domain or ID that setup stored |

When the comparison shows a difference, correct your value.